Sofia runs `claude remote-control` from a directory holding a dozen separate projects, then starts a session in one of its subfolders. The project's pre-approved commands have no effect, and she wonders whether serving the top directory should have covered everything inside it.

It doesn't. A Claude Code Remote Control session started in a subfolder of the directory that `claude remote-control` serves treats project configuration the way `claude -p` does in a never-trusted folder, unless you trusted that subfolder or its repository. Under those rules, `permissions.allow` entries and `additionalDirectories` in `.claude/settings.json` go unused, while settings-file hooks and the `env` block are used and `.mcp.json` servers connect without asking.

To get the project's allow rules applied, Sofia trusts the subfolder or its repository, for example by setting `projects["<path>"].hasTrustDialogAccepted` to `true` in `~/.claude.json`.